**Custom connector validation and OAuth issuers (Claude Desktop v2.7032.0)**

Custom connector validation in third-party (3P) deployments of Claude Desktop lost a temporary vendor-specific exception in v2.7032.0 (2026-09-22). With the exception removed, the check on OAuth authorization server metadata applies again: metadata that declares an issuer not matching the metadata URL fails validation. This release of the desktop app bundled Claude Code 2.1.280.